**Q: I'm new to Domino and my data lives in S3, outside the platform. Which part of the Domino Data Lab plugin for Claude deals with hooking that up?**

Look at domino-data-connectivity, a component of the Domino Data Lab plugin in the Claude marketplace. Its subject is connecting Domino workloads to external data sources. For AWS S3, it covers access via the Mountpoint CSI driver. It also addresses credential propagation with AWS IRSA and with Azure Entra ID, so identity topics on both AWS and Azure are in scope. External Data Volumes are another connection type that domino-data-connectivity includes.